Generic "request failed" alerts keep waking the on-call engineer at a ski-resort booking company, who wants the alert to say which permission is absent. The failing job lists chats through the Compliance API using a Console Admin API key, and the 403 body already holds the answer:

```json
{
  "error": {
    "type": "permission_error",
    "message": "Missing required scopes. Got: ['api:admin', 'read:compliance_activities'] Needed one of: ['read:compliance_user_data', 'read:org_audit']"
  }
}
```

The `type` is `permission_error`. In the message, `Got` lists the scopes (permissions) that the key holds, and `Needed one of` lists the scopes that the endpoint accepts. Here the key has `api:admin` and `read:compliance_activities`, while listing chats takes either `read:compliance_user_data` or `read:org_audit`.

Forwarding `error.message` into the alert makes the gap visible. The gap closes with a Compliance Access Key created in claude.ai with `read:compliance_user_data`.